**The shape of a request and a reply in the Anthropic PHP SDK**

A call to the Claude API from PHP involves a client, a request and a message object. The client is `Anthropic\Client`, and its constructor can be left empty. It picks up `ANTHROPIC_API_KEY` from the environment, or it uses another configured credential, such as a profile created by `ant auth login`.

Requests use PHP named arguments. The output limit is spelled in camelCase, `maxTokens`, and the conversation is an array of entries with `role` and `content` keys.

```php
use Anthropic\Client;

$client = new Client();

$message = $client->messages->create(
    model: 'claude-opus-5-6',
    maxTokens: 16000,
    messages: [
        ['role' => 'user', 'content' => 'Name three rivers in Portugal.'],
    ],
);
```

The reply's `content` property is not a string. It is an array of content blocks, and the blocks are polymorphic, meaning that elements of the same array can belong to different classes: `TextBlock`, `ToolUseBlock` or `ThinkingBlock`. Position therefore says nothing certain about type. The expression `$message->content[0]->text` throws whenever the first element is something other than a `TextBlock`. Extended thinking is one cause, because a `ThinkingBlock` can then occupy the first slot. Thinking is always on for Claude Opus 5.6, the model in this example.

Every block carries a `type`, and testing it before touching `->text` avoids the failure:

```php
foreach ($message->content as $block) {
    if ($block->type === 'text') {
        echo $block->text;
    }
}
```

This loop prints all of the text blocks in order. A `break;` placed directly after the `echo` stops it at the first one.